**Bringing an existing Bedrock agent under Terraform**

If a Managed Agents agent already exists on Amazon Bedrock and you want the Anthropic Terraform provider to manage it, the identifier you need is its agent ID. Put that ID in place of the `<agent_id>` placeholder, after the address of the resource that should receive the agent. The resource type is `anthropic_beta_bedrock_agent`, and the command that does the work is `terraform import`:

```shell
terraform import anthropic_beta_bedrock_agent.example_beta_bedrock_agent '<agent_id>'
```